Copying the setup of a surf-forecast bot into a second project looked like a job for a script: read each vault, webhook and destination with a read-only role, then recreate them. The script returns records with the secret parts missing. On Claude Platform on AWS, the `Get*` and `List*` wildcards in managed policies such as `AnthropicReadOnlyAccess` make these resources readable but never expose their secrets.

A vault can be read, but not its credential secrets. A webhook can be read, but not its signing secret. Registered encryption keys appear as ARNs and metadata, never as key material. The organization's telemetry destinations appear without their header values. The script is useful as a list of what exists, but the developer has to supply the secret values from somewhere else.